How much work a rejected MCP connector server name creates on Claude Opus 5.6 depends on whether the conversation has history. With none, put the new name in both `mcp_servers` and `tools`, and the fix is complete. With history, the old name also appears in the `mcp_tool_use` blocks being sent back. Updating them counts as editing earlier turns, which might require dropping the blocks that fail. The field to update in each of those blocks is `server_name`.